A roofing contractor's estimator splits a job among helper agents, one per building. After the office laptop wakes and reconnects, it fetches supplier prices for a helper that shut down in the meantime. On Claude Managed Agents, these helpers are subagents, each with its own thread. In a session created with `async_tools={"type": "enabled"}`, the setting covers subagents too, and their waiting calls reach the session stream.

A client that reconnects reads missed events with `client.beta.sessions.events.list(session.id)` and handles the tool-use events it finds. Anthropic's Python reference client skips calls that already have a result, but it doesn't check whether the calling thread still exists. It can therefore start a call whose subagent thread has terminated. To drop such calls, the developer also tracks `session.thread_status_terminated` events and doesn't start a call that came from a terminated thread.